**Content and workflows MCP Apps should avoid**

MCP Apps, the interactive interfaces that appear within Claude conversations, should stay away from three kinds of oversized design. The first is long-form or static content that is better suited for external viewing. The second is a complex multi-step workflow that exceeds the scope of the display mode the app is shown in, such as an inline card or full screen. The third is deep navigation, meaning drill-ins, breadcrumbs, or multiple views.